`TryPickErrored` is the method on `item.Result` that picks out a failed request among results of the Claude Message Batches API in the Anthropic C# SDK. It fills an `out` variable, named `failed` here. The error type is read through `failed.Error.Error.Type.Raw()`, a path in which `Error` appears twice and which ends with a call to `Raw()`.

```csharp
if (item.Result.TryPickErrored(out var failed))
{
    Console.WriteLine($"{item.CustomID}: {failed.Error.Error.Type.Raw()}");
}
```